Values left in your shell can change how a self-hosted Claude Managed Agents server makes model calls when you bring its Docker Compose stack back after a full disk, because Compose passes them along. Clear them with `unset ANTHROPIC_BASE_URL ANTHROPIC_API_KEY ANTHROPIC_AUTH_TOKEN`. A customized stack needs two more things in that terminal. A custom project name is exported as `COMPOSE_PROJECT_NAME`. Extra Compose files mean naming all files, `docker-compose.yml` and any `docker-compose.override.yml` among them, in `COMPOSE_FILE`, as in `export COMPOSE_FILE=docker-compose.yml:docker-compose.egress.yml`.